Signature blocks, legal clauses, a company description, a benefits blurb and how-to-apply language are the kinds of standing text a business reuses across hiring documents. If they appear in a user's existing offer letter, interview guide or job post, Claude is told to carry them into the new draft, along with the section names, the order of sections and the tone. The instruction comes from the job-post-builder skill in Anthropic's Small Business plugin.